**Questions and answers: timing and referrals in the lead-finder skill**

*Why does current activity count as much as a good match?*
The lead-finder skill in Anthropic's Small Business plugin scores prospects for a business owner, and two of its components weigh 40% each. Fit is the match to the customer profile, and signal is evidence that something is happening at the company right now. The skill's scoring guide made them equal on purpose, reasoning that contacting a well-matched company where nothing is happening amounts to a cold call, and that cold calls are what the owner was already doing badly.

*What does signal add to a list of companies?*
The guide says it is what separates a prospect list from a directory.

*Which signals rate highest on the 0 to 10 scale?*
A 10 goes to a new location, an expansion or a major permit filed, because such a company is spending and its existing vendors may not scale. A 9 goes to hiring for a role related to what the owner sells, which indicates that budget has already been approved.

*What happens when two leads have the same score?*
The tie breaks toward signal recency. A trigger from last week wins over one from last quarter.

*How else does the skill steer the owner away from cold outreach?*
Claude is told to hunt for warm paths, such as a shared customer or mutual connection who would make an introduction. The method is to cross-check target companies against the owner's existing customer list, shared associations and overlapping geography. The guide claims that a referral route converts several times better than anything cold and that owners consistently underestimate how many they already have.